`Application.onCreate` is where the Zoom Contact Center Android SDK should be initialized, according to the Contact Center Android troubleshooting guide in the Zoom plugin, a partner-built Claude plugin in the anthropics/knowledge-work-plugins repository. The guide gives this placement as its fix for one symptom, the SDK working inconsistently across an app's screens. It attributes that symptom to the SDK being initialized too late.